**Checklist for a retry mismatch that makes no sense**

Two requests seem identical, yet the retry of a Claude refusal is rejected as not matching. Ask these questions:

1. Do the refused request and the retry list the same betas? One extra or absent beta can be reported as though the body had changed.
2. Did any code strip thinking blocks along the way?

Both are easily overlooked reasons for the error `does not match the original refused request` in fallback credit, the beta enabled with `fallback-credit-2026-07-01`.